**Building a report from an uploaded file**

An owner who has only a sales CSV to upload, and no connected tools, still gets a report definition of exactly the same shape as one built on connectors. Missing data is the only thing that degrades such a report. That is the position taken in the report spec reference of the report-builder skill in Anthropic's Small Business plugin, where the Sources field accepts "uploaded file" in place of connector names.